One paying customer never shows up on a renewals specialist's radar. Hardly anyone there uses the product, and nobody from the company posts or reacts in the user community. With nothing to respond to, he is tempted to mark the account as fine.

The "Common Room Signal Types — Interpretation Guide," found in the Common Room plugin's account-research skill, warns against that reading. One of its interpretation principles is "Absence of signals is a signal." The guide spells out the case: minimal usage combined with no community engagement at a paid account is a risk indicator. The statement names three conditions together, which are minimal product usage, no community engagement and paid status. His quiet customer meets all three, so he should record it as showing a risk indicator.